**I'm writing a parser for Claude API citations on plain-text documents. Which fields does each one have?**

For a plain-text document, each entry in a text block's `citations` list has the type `char_location` and looks like this in Python:

```python
{
    "type": "char_location",
    "cited_text": "Opened blenders can be returned within 15 days. ",
    "document_index": 0,
    "document_title": "Returns policy",
    "start_char_index": 47,
    "end_char_index": 95,
}
```

`cited_text` is the quote. `document_index` identifies which document it came from, with 0 meaning the first one you sent, and `document_title` gives that document's title. `start_char_index` marks where the quote begins, and `end_char_index` is the first character after it. PDF citations locate quotes differently, using `start_page_number` and `end_page_number`.